**Q: I learn best by poking at things, not by reading long explanations. What hands-on ways did Anthropic point people to for learning what Claude can do?**

Two interactive options were named as of July 2, 2024. The first was the Claude Cookbooks. The second was the Developer Console, with its prompt generator tool.

That pair comes from a reference answer in the evaluation set of the Claude Cookbook guide to retrieval augmented generation (RAG), published on that date. In one recorded evaluation run, a generated answer named the Cookbooks but gave "Claude for Sheets usage examples" as the second method. Claude 3.5 Sonnet, acting as judge, marked it incorrect because it left out the Developer Console and its prompt generator tool.